Sign in with Claude is a Claude Platform feature that lets an application sign its users in with their Claude account. The user is sent to `auth.claude.com`, signs in to Claude there, approves the app, and returns to the application. The feature is a Beta Service, meaning prerelease software provided under the developer's agreement with Anthropic, such as the Commercial Terms of Service, and the Service Specific Terms. Endpoints, parameters and behavior can change during the beta, and it might not be suitable for production use.